**Worked example: one terminal session on Claude Code 2.1.345**

Priya uses Claude Code's screen reader mode, and her installation had just reached 2.1.345 (December 10, 2026). The session below shows four changes from that release.

She typed `@` to mention a file and pressed Down to move through the suggestions, since Up and Down now stepped through the `/` and `@` lists. Partway through answering a later prompt she pressed Ctrl+C, which cleared the text field. When she opened `/diff`, it said which item was selected, as tabs and MCP questions and forms now also did. Enter ran a command only when she had arrowed to it or typed its full name.

She asked Claude to rename a function. Claude asked whether the tests should be renamed too. The other actions it had planned in that reply did not run. Once she answered yes, Claude decided afresh what to do.

Weeks earlier she had asked Claude to remember this instruction:

```
always push after you commit
```

Auto memory in 2.1.345 let Claude act again on a go-ahead it had been asked to remember, so it committed and pushed without asking her each time.

Her last concern was `/autocompact`. For Claude Code on the web, the release saved the size she set for most of her later cloud sessions on the same model. In a terminal or VS Code that behavior needed v2.1.340 or later, a condition her version met.